A critical fix is the only kind of change that the Model Context Protocol (MCP) specification accepts after hard freeze, 1 month before release. The primary release manager coordinates each one through a regular pull request, with no separate SEP (MCP proposal), sponsor, or meeting presentation, and confirms that it meets the hard-freeze criteria: it addresses a critical security vulnerability, or a correctness or interoperability defect that blocks the release. The pull request documents the defect, why the fix cannot wait for the next release, the smallest change that fixes it, and the effect on SDKs and release artifacts.